**My Claude response stopped at `max_tokens` and I have a token. Before I try it: what's the risk in setting a different `thinking.block_binding` on the next request?**

The request might be rejected. Resumable Messages (beta) does count `thinking.block_binding` among the settings that a resuming request can change. However, a new value can change which blocks Claude sees. The request returns `resumption_request_changed` when two conditions hold together: the blocks Claude sees have changed, and the token came from a stop at `max_tokens` or at the server timeout. Your token already meets the second condition, so the outcome depends on whether your edit alters those blocks. Keeping the earlier value avoids this cause of the error.